# Design Note: Showing Cache-Write Estimates from TypeScript Agent SDK Hooks

**Goal.** Our application, built on the TypeScript Agent SDK, should display the SDK's cost estimates when a model switch is requested and when a session starts. Both numbers arrive through hooks, the callbacks that the SDK runs at named events.

**Model switches.** We use `PreModelSwitch` because it fires before the requested switch takes effect. `PreModelSwitchHookInput` describes the switch with `from_model`, `to_model` and `requested_model`, the last of which is a string or `null`. Its `source` is `"command"`, `"picker"` or `"sdk"`.

Five more fields estimate what it costs to re-send the conversation to the new model:

- `context_tokens`, a number
- `prompt_cache_warm`, a boolean
- `cache_ttl`, either `"5m"` or `"1h"`
- `estimated_cache_write_usd`, a number
- `pricing`, one of `"configured"`, `"catalog"` or `"default"`

All five are required, so the display can read them directly. We label the dollar figure as an estimate and show `pricing` beside it.

**Session starts.** `SessionStartHookInput` also declares `context_tokens` and `estimated_cache_write_usd`, but there they are optional. So are `prompt_cache_likely_expired`, `seconds_since_last_response`, `model`, `agent_type` and `session_title`. The required field is `source`, which takes `"startup"`, `"resume"`, `"clear"`, `"compact"` or `"fork"`.

**Decision.** One formatter serves both events and treats the estimate as possibly absent:

```typescript
function estimateLabel(input: SessionStartHookInput | PreModelSwitchHookInput): string {
  const usd = input.estimated_cache_write_usd;
  return usd === undefined ? "no estimate" : `about $${usd} (${input.source})`;
}
```

The cache booleans stay separate, since the two inputs name them differently: `prompt_cache_warm` on the switch and `prompt_cache_likely_expired` on the start.